**What `thread_not_found` reports, and what it leaves out**

`thread_not_found` appears in the `error.details.error_code` field of an HTTP 404 response from the Claude API. It answers a continue request, the kind of Messages API call that extends a message thread (a conversation kept briefly on the server, in beta) by sending only new messages. The code says that the API is unable to continue the thread, and the response does not explain the cause. Status 404 is also what a request for a nonexistent model receives, so confirm that the code is `thread_not_found` before resending the whole conversation.